**Scheduled deployments in Claude Managed Agents**

A scheduled deployment is the Claude Managed Agents feature that lets an agent begin its own sessions on a recurring cron schedule. Work that repeats on a predictable cadence, such as a weekly compliance scan, fits this model: the schedule starts each session autonomously. Deployments are created and managed through the Deployments API, which belongs to the Claude API, and you can inspect a deployment's run history there too.

The feature is in beta and uses the beta header `managed-agents-2026-04-01`. Three platforms offer it, each in beta: the Claude API, Claude Platform on AWS, and Claude Models on Google Cloud (Anthropic managed).

A deployment combines two things: the session configuration that each run needs, and a `schedule` (written `Schedule` in the C# and Go SDKs). Within the session configuration, the agent configuration and the environment configuration are mandatory. Files, GitHub repositories, memory stores and vaults are optional additions.

Each run produces a session, and sessions are stateful resources whose transcripts stay in place until you delete them. Scheduled deployments are not eligible for zero data retention (ZDR). The one exception is self-hosted Managed Agents under Legacy ZDR.

An organization can hold up to 1,000 scheduled deployments. Teams that need a higher number should contact Anthropic support.